**Cross-checking an eval against usage or billing records**

If the provider serving a Claude eval makes usage or billing records available, compare the run's aggregate with those records one time. The comparison helps confirm that the intended model did the work. It is worth doing because a result from the wrong model says nothing about the model under test, and the switch may leave no other visible trace. The risk being checked for is silent model substitution, as happens with a provider fallback or capacity reroute.